**How does a file get from Claude's sandbox into my API response? I don't see what decides which ones come back.**

Location and timing decide it. With the code execution tool on the Claude API, each `bash_code_execution` call (one shell command Claude runs) is given a fresh, empty directory, exposed to the command as `$OUTPUT_DIR`. Once the command finishes, whatever files sit at the top level of that directory are captured and listed as `file_id` entries in the result's `content` list. You then download them with the Files API. Capture is per command, since the next call starts with a different empty directory. Files written to any other location remain in the container and aren't returned.